**Found-but-failed-to-launch errors: usual cause and fix**

`Failed to start Claude Code` in the Python Claude Agent SDK and the `exists but failed to launch` messages in the TypeScript Claude Agent SDK usually share one cause. The resolved path points at something that can't run, such as a text file, a directory, or a file without execute permission. To fix it, confirm that the configured path leads to the `claude` executable itself and that the file has execute permission. TypeScript users have one more check: the directory set in the `cwd` option must exist.